Jonas is building an internal dashboard of Claude adoption and reused the same five product columns for every panel. The plugin panel never shows a row for `chat` or `office_agent`, and he suspects a bug in his import job.

Nothing is broken. On the organization analytics `/plugins` endpoint, the `product` field takes only three values: `cowork`, `claude_code` and `chat_cowork_unified`. Those are the only surfaces with plugin attribution. The third value stands for Chat and Cowork unified, which is Cowork's features inside claude.ai chat.

His five-column layout matches Get Connector Usage (`GET /v1/organizations/analytics/connectors`, for Claude Enterprise organizations with a `read:analytics` API key), where `product` can be `chat`, `claude_code`, `cowork`, `office_agent` or `chat_cowork_unified`. For the plugin panel, Jonas should remove the `chat` and `office_agent` columns, since `/plugins` will not produce rows for them. The `product` field is present only when the request grouped by `product`.